**Delete Bundle Domain (Claude Tag API, beta)**

Delete Bundle Domain removes one Bundle Domain from a Claude Tag Bundle. A Bundle Domain is an entry that allows or blocks requests in the sessions that can use the Bundle. After the deletion, the requests that the entry allowed or blocked are decided by what else covers them.

```http
DELETE /v1/organizations/claude_tag/bundles/{bundle_id}/domains/{domain_id}
```